**Q: I want to copy an existing role in Zoom Contact Center through the API and give it to someone. What scope would that fall under, and what about just viewing roles?**

Copying and assigning both fall under the classic OAuth scope `contact_center_role:write:admin`, described as "Manage your contact center role information". Its associated APIs are Create a role, Update a role, Delete a role, Duplicate a role, Assign a role, Unassign a role and Delete role privileges.

Viewing has a separate scope, `contact_center_role:read:admin` ("View your contact center role information"). That one covers Get a role, List roles and List users of a role. The Zoom plugin for Claude records both scopes in its OAuth skill's `classic-scopes.md` file, which draws on Zoom's developer documentation.